`/api/v2/` and `/rest/api/` are the two path prefixes of the Confluence Cloud REST API, according to the confluence-api skill in Anthropic's claude-tag-plugins repository. The first holds version 2 of the API. The second holds version 1, which covers the legacy endpoints and CQL search. Both sit beneath the site's `/wiki` root, which the skill writes as `${CONFLUENCE_BASE}`, so a v2 page listing is at `${CONFLUENCE_BASE}/api/v2/pages`.